`Metric.id` is required on every `Metric`, the object defining a grading criterion in a hillclimb/v2 `state.json`. It does two jobs: it is the key used in `scores{}`, and it serves as the `label` when none is given. Labels should be 14 characters or fewer, since the report legend has limited width and truncates longer text with an ellipsis.

```json
{ "id": "cites_evidence_correctly", "label": "Citations", "kind": "binary" }
```

Here the short `label` keeps the long id out of the legend.